**Fields of `SDKSystemMessage`**

`SDKSystemMessage`, the system initialization message of the TypeScript Agent SDK, declares fifteen required fields and eight optional ones. The required set is `type`, `subtype`, `uuid`, `session_id`, `apiKeySource`, `claude_code_version`, `cwd`, `tools`, `mcp_servers`, `model`, `permissionMode`, `slash_commands`, `output_style`, `skills` and `plugins`. Each item in `plugins` is an object with a `name` and a `path`. The fields marked optional are `agents`, `betas`, `terminal_slash_commands`, `plugin_errors`, `fast_mode_state`, `fast_mode_disabled_reason`, `effort` and `capabilities`.

```typescript
plugins: { name: string; path: string }[];
agents?: string[];
betas?: string[];
```